A startup's only engineer already gets Zoom alerts about meetings and recordings, and now wants to hear about accounts being added and removed, changing this from code. The JavaScript example in the partner-built Zoom plugin, in Anthropic's knowledge-work-plugins repository, updates a webhook subscription with an axios `PATCH`:

```javascript
async function updateWebhookSubscription(accessToken, events) {
  const response = await axios.patch(
    'https://api.zoom.us/v2/webhooks/options',
    { events },
    {
      headers: {
        'Authorization': `Bearer ${accessToken}`,
        'Content-Type': 'application/json'
      }
    }
  );
  return response.data;
}

await updateWebhookSubscription(token, [
  'meeting.started',
  'meeting.ended',
  'recording.completed',
  'user.created',  // New event
  'user.deleted'   // New event
]);
```

The request goes to `https://api.zoom.us/v2/webhooks/options` with `{ events }` as its body, the access token in a Bearer `Authorization` header, and `Content-Type: application/json`. To add events, the example passes the existing three together with the two new ones.